CoCounsel Legal, the Thomson Reuters product available in Claude through a connector, is described in its Claude marketplace listing as delivering "fiduciary-grade agentic AI." The same sentence of the listing names two foundations for the product. It says CoCounsel Legal is "built on the authority of Westlaw and the guidance of Practical Law." These phrases are the listing's own characterization of the product.